Renaming a model is possible on a self-hosted Claude Managed Agents server, but swapping it for another is not. The server prepares every request for whichever model the agent names, so a mapped ID has to refer to that same model. When your cloud account lists the model under an ID other than the one being sent, pair the Claude API ID with the account's ID by uncommenting `model_id_overrides` in the provider's sample:

```yaml
inference:
  provider: bedrock
  region: us-east-1
  model_id_overrides:
    claude-opus-5-6: us.anthropic.claude-opus-5-6
```